# Slack Plugin Setup Compared: Claude Code and Cursor

The Slack plugin works with both Claude Code and Cursor, and in each case it connects to the same place: the Slack MCP server that Slack hosts at `https://mcp.slack.com/mcp`. Neither tool runs the server locally, because the plugin is remote-server only and a local installation is not required or supported. The two tools differ in how the server is added, how sign-in starts and how the configuration is written.

| | Claude Code | Cursor |
|---|---|---|
| Adding the server | Configured automatically when the plugin loads | Add to Cursor button, or manual entry in the MCP tab of Cursor Settings |
| Signing in to Slack | A prompt to authenticate via OAuth | A connect button that appears once the configuration is added |
| Authentication block | `oauth` | `auth` |
| Client identifier | `"clientId": "1601185624273.8899143856786"` | `"CLIENT_ID": "3660753192626.8903469228982"` |
| Callback port | `"callbackPort": 3118` | Not in the configuration |
| Type field | `"type": "http"` | Not in the configuration |

Both configurations name the server `slack` and place it under `mcpServers`. Claude Code's version is kept in `.mcp.json`.

Cursor's manual route starts at Cursor → Settings → Cursor Settings, which also opens with `Cmd+,` on macOS or `Ctrl+,` on Windows/Linux. From there the user clicks the MCP tab, adds the Slack configuration, saves it and clicks the connect button to authenticate into the Slack workspace.